# Worked example: following one question through a compaction

Consider one question run through `sample()`, the loop function in the Claude Cookbook's Python agentic search harness (`claude-sonnet-5-5`, Claude Messages API). It calls the API up to `max_turns` times, 100 by default. Server-side compaction, a beta enabled with `compact-2026-01-12`, summarizes the history at a threshold:

```python
context_management = {
    "edits": [
        {
            "type": "compact_20260112",
            "trigger": {"type": "input_tokens", "value": 200_000},
            "instructions": "Your summary MUST begin by restating the user's "
                            "ORIGINAL QUESTION verbatim and in full ...",  # shortened
        }
    ]
}
```

`trigger` holds the input-token threshold and `instructions` holds the custom summarization prompt. The counts below are illustrative.

**Turn 0.** The response has 12 `server_tool_use` blocks, so the tool-call count becomes 12. The loop adds `input_tokens`, `output_tokens` and `cache_read_input_tokens` from `usage` to its totals and stores the content as `messages[1]`.

**Turn 1.** Input passes 200,000 tokens. The content, stored as `messages[2]`, has 9 `server_tool_use` blocks and a `compaction` block at index 5. The count reaches 21.

**Truncation.** The harness's `truncate_to_last_compaction` helper scans from the end, finds that block and returns:

```python
mi, bi = 2, 5
trimmed = {**messages[mi], "content": messages[mi]["content"][bi:]}
messages[:] = [messages[0], trimmed, *messages[mi + 1 :]]
```

`messages[1]` and the first five blocks of `messages[2]` are dropped. The server discarded them when it compacted, and resending such history adds overhead and can breach the 32 MB request-body limit on long runs. `messages[0]` stays so the request begins with a user turn.

**Turn 2.** The agent works from the summary. Without custom `instructions`, that summary would cover its findings and omit what it was asked. On long questions the agent then often asks for the question again, which earns a zero.